**What can a text editor code execution result contain?**

*So my app keeps conversation history for the beta Messages API, and now I need to handle results from the `text_editor_code_execution` server tool. How many kinds of content should I plan for?*

Plan for four. In the beta Messages API, the `content` of a `text_editor_code_execution_tool_result` block is an error, a view result, a create result or a string-replace result. The create result has the type `text_editor_code_execution_create_result` and a boolean field, `is_file_update`. Whichever variant is inside, the outer block requires `content` and `tool_use_id` and accepts an optional `cache_control`. Here is the create case:

```json
{
  "type": "text_editor_code_execution_tool_result",
  "tool_use_id": "srvtoolu_abc123",
  "content": {
    "type": "text_editor_code_execution_create_result",
    "is_file_update": false
  }
}
```